**Finding the minute a spike began**

During an incident review, Ravi, a site reliability engineer, must pin down when token consumption jumped. Hourly totals are too coarse. The Claude API's beta endpoint `GET /v1/organizations/analytics/usage` reports minute by minute with `time_bucket_width=1m`, but the range may then span at most 24 hours. The cap falls to 6 hours when `group_by[]` includes `claude_project_id` (the claude.ai Project) or a tag. Because Ravi wants a breakdown per Project, he picks a six-hour window:

```
GET /v1/organizations/analytics/usage?starting_at=2026-06-02T08:00:00Z&ending_at=2026-06-02T14:00:00Z&time_bucket_width=1m&group_by[]=claude_project_id
```

A full day per Project takes four such windows. `ending_at` is required with any bucket width, and with `1m` or `1h` buckets `group_by[]` takes only one tag. Ravi uses a key with the `read:analytics` scope or an Admin API key. Organizations with HIPAA readiness enabled can't call the endpoint; they receive a 400 error.